Per-path prompts are what give a hierarchical Claude ticket classifier its main advantage. In this design, intents sit in a tree, and every parent path, such as "Technical Issues" or "Billing Questions," can have a different prompt. Classification under each parent becomes more targeted and context-specific, which can lead to improved accuracy and more nuanced handling of customer requests. The disadvantage to weigh is latency, which can rise when multiple classifiers are used.